**Q: Am I right that turning on Claude Code telemetry doesn't capture what people type as prompts unless we ask for it? And why would we want to?**

That's right. Claude Code telemetry does not log user prompts automatically, because prompts may hold sensitive content. An organization has to opt in specifically.

Anthropic says logging prompts is a good way to understand everything users are trying to build, since not all work ends in a pull request. Its examples are a site reliability engineer (SRE) using Claude Code to troubleshoot an incident and a sales engineer generating sample data for a live demo. Neither session produces a pull request, yet both speed up those teams' workflows.